Jonas just finished installing Claude Code on his laptop before a weekend hackathon. He can't find any separate sign-in screen, and he wonders whether he skipped a step and how the tool is supposed to know who he is.

He hasn't missed anything. Starting Claude Code and logging in are a single step, and both begin with the same command:

```
claude
```

The first time that command is run, Claude Code prompts the user to log in to their Anthropic account. Jonas opens his terminal, types `claude`, and follows the login prompt that appears. Installation was the first of the two setup steps and this is the second, so once he has logged in, the terminal-based assistant is ready to help with his hackathon project.